Oksana is the named owner of the specification for a city transit app. Before a planning meeting she wants to see whether the specification is marked as approved, whether strict mode is on, and which add-ons to the guidelines her project picked. She may change one of them.

The project runs on SpecSheriff, a Claude marketplace plugin for spec-anchored development, and the skill for this is spec-settings. It shows and changes the settings that only an owner of the specification changes. There are three: the specification's approval status, its strict flag, and the extensions of the guidelines that the project has chosen. These match Oksana's three questions, and spec-settings handles both the viewing and the editing. The ownership condition matters here: she changes these settings as an owner, whereas a teammate who is not an owner does not.